**Q: Does the creative AI Fluency course ever cover when *not* to hand something to AI?**

Yes, that is part of the outer loop. In the Claude Academy course "AI Fluency for creative work", the outer loop joins two competencies, Delegation and Diligence, and you use this Delegation-Diligence loop on an actual decision to break down when and how to apply AI to your creative work. The same part of the course names common pitfalls that come with AI use in creative practice. It also builds your ability to recognize the moments to step back and not delegate.